If two Claude API calls return the same values, comparing their responses with `==` in the Anthropic Ruby SDK yields true, because equality depends on structure. These objects can also be pretty-printed, as can their classes, and converted with helpers such as `#to_h`, `#deep_to_h`, `#to_json` and `#to_yaml`. Parameter objects behave the same way. All of these conveniences come from `Anthropic::Internal::Type::BaseModel`.

```ruby
a = Anthropic::MessageParam.new(role: "user", content: "Hi")
b = Anthropic::MessageParam.new(role: "user", content: "Hi")

a == b # => true
pp(a)
pp(Anthropic::MessageParam)
a.deep_to_h
```